**Stopping an agent query at a dollar amount**

To halt a TypeScript Agent SDK `query()` call based on cost, give it a USD threshold that is compared against a client-side cost estimate. Two caveats apply. The estimate may overshoot the threshold, so set it below the amount you truly cannot exceed. Also, resuming a session does not carry earlier totals into the count, because just the call's own spend is measured. The threshold goes in the number option `maxBudgetUsd`.

```typescript
// sessionId is the session being resumed; its restored totals don't count
const options = { resume: sessionId, maxBudgetUsd: 1.5 };
```